At a game studio, Hana notices that her teammates begin Claude Code sessions by pasting the same paragraph explaining the repository layout and the studio's naming rules. People who forget the paragraph get code that ignores local conventions.

CLAUDE.md files replace that habit. A CLAUDE.md is documentation written for Claude Code that helps it understand a codebase and its coding standards, and investing in such documentation is a recommended practice for organizations rolling out Claude Code.

These files can be deployed at multiple levels. Hana creates a CLAUDE.md in each game's repository as shared configuration, describing that project's structure and standards. For conventions that apply across the whole studio, an organization-wide CLAUDE.md can be deployed as well, so the guidance doesn't rest on one person remembering to paste it.